Checking a crypto token often starts with a few basic numbers: what it costs, its market cap, how much supply exists, who holds it, how much volume it trades and how liquid it is. A Claude user can get all six for any token, together with quantitative scores for momentum and risk, through the Nansen plugin. Those scores are Nansen's own, according to the plugin's listing in the Claude marketplace.